**Q: I remember a preview called Claude Code Security from a while back. Am I right that Claude Security is the same product under a new name?**

Yes. Before its public beta on April 30, 2026, Claude Security was offered as a limited research preview under the name Claude Code Security. Availability changed along with the name: the research preview was limited, while Anthropic opened the public beta to all Claude Enterprise customers. Under the name Claude Security, the product scans codebases for vulnerabilities and drafts targeted patches, which gives a team a proposed fix to review with each finding.